Health Connect is Android's centralized platform for health and fitness data. It gathers information from fitness apps and wearables, such as Fitbit, Samsung Health, and Google Fit, into a single, secure location. Claude for Android reads health data through Health Connect, which means any app a person has connected to Health Connect becomes a possible source for Claude's analysis. Claude's health features are in beta on Pro, Max, and Ultra plans only, require Android 14 or later, and are limited to users in the US.